**Telemetry default changes when Claude Desktop leaves a bootstrap server**

A Claude Desktop fleet configured by a bootstrap server has essential and non-essential telemetry off by default. Under the Enterprise Admin Console, the default for both is on. An administrator who wants telemetry to stay off after the migration opens **Organization settings > Desktop 3P**, goes to the **Telemetry & updates** page, and turns on the **Block essential telemetry** and **Block nonessential telemetry** switches.